The Feature Factory, a development system built with Claude Code, began from a question that Twilio's Michael Carpenter described to Anthropic. He said he did not start by asking "can AI help?", since everyone knows AI can help write code. He asked instead how to structure AI collaboration so that it produces work you would actually ship. For him that meant production-ready serverless functions with test coverage, error handling and documentation, and it excluded prototypes.